**Before I try the scheduled repository reviewer notebook: is this going to run up a big bill?**

It shouldn't. A full pass through the live runs in the Claude Cookbook notebook "Build a scheduled repository reviewer" typically costs about a dime in API usage. Runs of the companion script, `scheduled_review.py`, cost a similar amount. You don't need to guess at the actual figure either, because every run prints its own cost in its summary line. The Claude Agent SDK reviewer in the recipe also sets `max_budget_usd`, which bounds the spending of an unattended run.